Dmitri's script assigns tickets to queues, and he has written a pile of regular expressions to dig the queue name out of whatever text comes back. A stop sequence, a string at which Claude ends its reply, replaces that workaround. The Claude Cookbook guide "Classification with Claude" pairs two steps in the Anthropic Python SDK with Claude Haiku 5.5: the prompt asks for the label between `<category>` tags, and the request sets the closing tag as the stop sequence.

```python
response = client.messages.create(
    messages=[{"role": "user", "content": prompt}],
    stop_sequences=["</category>"],
    max_tokens=4096,
    model="claude-haiku-5-5",
)
```

Claude stops immediately after the label. The closing tag is trimmed from the reply, so Dmitri receives text shaped like `<category>Claims Disputes`. His parser should therefore take what follows the opening tag in the text blocks and not search for `</category>`.